Counting the items in a single Claude API list response can understate how many exist, since list endpoints deliver results page by page. Each response places one page in its `data` array. To control the page size on an endpoint that uses `page` cursors, a developer sets a maximum number of items per page through the `limit` query parameter, as in this request to the beta Sessions API:

```
GET /v1/sessions?limit=25
```

No more than 25 sessions come back in `data` for that call.